**Who configures login for the place where you click Run check?**

You do. When your organization hosts Claude Managed Agents on its own server, setting up how people sign in is one of your tasks. The interface they sign in to is the console on your server, the same one that offers the **Run check** button for an on-demand risk detection review of agent sessions by Claude. To get that sign-in working, follow the Claude Platform guide named *Use the console on your server*.